A university lab programmer has a training simulation in Unreal that can already enter a video call. Two questions remain on her list: where her code should react to things that happen while the call is running, and what it should do once the call is over.

Both are settled by the last two steps of the Unreal Lifecycle Workflow document in the Zoom plugin's Meeting SDK skill, part of Anthropic's `knowledge-work-plugins` repository on GitHub. According to that guidance, step 4 of a Zoom Meeting SDK integration in Unreal is in-meeting event handling, and it goes through the wrapper's event interfaces. The wrapper is the Unreal layer initialized at project startup in step 1. Step 5 closes the lifecycle with cleanup and the release of the session and its resources.

She therefore connects her in-call logic to the wrapper event interfaces and finishes the flow with cleanup and session/resource release.